TTFT, or time to first token, captures how long a Claude model takes to generate the first token of its response, counted from the moment the prompt was sent. The metric is particularly relevant with streaming, the Claude API feature that starts returning a response before the full output is complete, when the goal is an experience that feels responsive to users.